**`consolidated-dataset.md`**

`consolidated-dataset.md` is a handoff contract in the Claude for Manufacturing plugin, meaning a file that defines the data shape one skill emits and others read. The `data-consolidate` skill emits it. Every data-dependent skill in the plugin consumes it, and it is also the mapping target for `custom-connector`. It is used in chains 1 and 3, two of the plugin's numbered sequences of skills.